**Briefing: How the FDA Protocol Template Protects Endpoint Data**

**Subject.** FDA-Clinical-Protocol-Template.md is an asset of the clinical-trial-protocol skill in the anthropics/healthcare repository. It is a suggested format for Phase 2 and 3 NIH-funded trials under an Investigational New Drug (IND) or Investigational Device Exemption (IDE) application. Several of its instructions bear on whether outcome data are complete and comparable.

**Missing participants.** Section 7.3 regards participants as lost to follow-up when they no longer report to scheduled visits and cannot be reached to finish all protocol-required procedures. Because information important to endpoint evaluation disappears with them, the template identifies validity as a potential issue. Authors are asked to describe the nature and duration of follow-up and how they plan to minimize both loss to follow-up and missing data.

**Outcome definitions.** Section 8.1, Efficacy Assessments, wants the definitions that characterize outcomes explained fully. It illustrates this with the criteria for determining acute myocardial infarction, the characterization of a stroke as thrombotic or hemorrhagic, and the line between transient ischemic attack and stroke.

**Laboratory consistency.** Laboratory methods should allow comparison over time and across participants, which the template calls longitudinal and cross-sectional comparison. A consistent method for the whole study, or one central laboratory for a multi-site study, are its examples. The protocol addresses compliance with the Clinical Laboratory Improvement Amendments (CLIA) of 1988 or briefly explains why compliance is not required. It also states whether tests such as diagnostics are commercially available or under concurrent development.

**Rescue medication and results.** If applicable, 8.1 addresses when endpoints will be assessed with respect to dosing of rescue medication. It also discusses which results of study-specific procedures, such as imaging or laboratory evaluations, will be provided to participants.